**While debugging why someone in our Claude Enterprise org is capped at $500, I want to see the actual rule behind that number rather than the computed result. Possible?**

Yes. The member's row from `GET /v1/organizations/spend_limits/effective` includes a `spend_limit_id` field that references a configured spend limit. Pass that ID to `GET /v1/organizations/spend_limits/{spend_limit_id}`, and the Spend Limits API returns that one configured row. The Python SDK equivalent is `retrieve`:

```python
import anthropic

client = anthropic.Anthropic()

spend_limit = client.beta.organization.spend_limits.retrieve(
    "spl_01XyZaBcDeFgHiJkLmNoPq"
)
print(spend_limit.id, spend_limit.amount or "none")
```

An Enterprise Admin API key with the `read:spend_limits` scope is enough. The `amount` is in cents for USD, so $500.00 appears as `"50000"`, and it can be null.